A podcast producer on a Mac has a saved preference for a different speech engine, yet her transcripts keep coming from Whisper. She wants to know which engine does the work and why her choice isn't being used.

Minutes Conversation Memory, a Claude marketplace plugin, transcribes on-device with sealed local whisper.cpp. Its listing explains the behavior she sees: retained Parakeet and Apple Speech preferences resolve to Whisper until those helpers support secure byte transport. Her preference is retained, but for now Whisper handles the audio.

Summaries can stay local too. Minutes offers optional on-device summarization with Apple Foundation Models on macOS 26+, so the producer can use it if her Mac runs macOS 26 or later. The listing states that the audio never leaves the machine.